**Reviewing a colleague's PR that moves Claude Sonnet 4.6 to adaptive thinking. What should I verify before approving?**

A complete migration from extended thinking (fixed budget) to adaptive thinking on the Claude API covers six items:

1. `budget_tokens` is gone and `thinking.type` is `"adaptive"`.
2. `output_config.effort` is set, with a level chosen from your team's own evaluations.
3. The `interleaved-thinking-2025-05-14` beta has been removed.
4. Response handling reads content by block type and works with or without thinking.
5. `display` is set if the app shows thinking text. Claude 4.7 and later models return it empty until `display` is `"summarized"`.
6. `max_tokens` leaves room for thinking plus the answer.

Make sure that the change leaves requests to Claude Haiku 4.5 or Claude Opus 4.5 alone, because those models have only extended thinking.